**Q: How do I control which model the `opus` and `sonnet` aliases use in Claude Code?**

Use environment variables. Claude Code 1.0.88 introduced two of them for controlling model aliases, the short names that stand in for a model:

```
ANTHROPIC_DEFAULT_SONNET_MODEL
ANTHROPIC_DEFAULT_OPUS_MODEL
```

Between them, they control three aliases: `opusplan`, `opus` and `sonnet`.

Version 1.0.88 also changed what the customizable status line receives. From that release, the status line input includes `exceeds_200k_tokens`, which matters if you have set up your own status line with `/statusline`.